The media stream object in the Zoom Video SDK for Web, obtained with `client.getMediaStream()` after joining a session, controls local video and audio. Video is handled by `startVideo()` and `stopVideo()`. Audio is handled by `startAudio()`, `muteAudio()` and `unmuteAudio()`. Every one of these five methods is awaited.

```javascript
await stream.startVideo();
await stream.stopVideo();

await stream.startAudio();
await stream.muteAudio();
await stream.unmuteAudio();
```